**An ordered checklist for a rejected federation JWT**

Manual debugging of a failed Claude Platform token exchange under Workload Identity Federation follows a set order. Issuer (`iss`) comes first, audience (`aud`) second, subject (`sub`) and the rule's `claims` entries third, the time claims `exp`/`nbf`/`iat` fourth, and reachability of the signing keys (JWKS) last. Each is compared with the registered issuer and federation rule. None of the claim checks is possible until the assertion you sent is decoded, which this `jq` pipeline does:

```bash
jq -rR 'split(".")[1] | gsub("-";"+") | gsub("_";"/") | @base64d | fromjson' <<< "$JWT"
```